**Q: Checking my understanding of Claude Code's `disableSkillShellExecution`: despite the name, it covers more than skills, correct?**

Correct. The `disableSkillShellExecution` setting, added in Claude Code 2.1.91, disables inline shell execution in three places: skills, custom slash commands and plugin commands. The name mentions only skills, but your own custom slash commands and the commands supplied by plugins are affected as well. If any of those rely on running shell inline, expect that inline execution to stop once the setting is on, in all three places together.